Dmitri, a freelance developer, copies a settings block from one client's project into another client's. The ID in it worked fine before, but now his request fails with HTTP status 404.

In the beta Environments API of the Claude platform, the error code `environment_not_found` has HTTP status 404. It means that `settings.environment_id` names no Environment within the organization's reach, so the organization making the request matters as well as the ID itself.

Dmitri's fix starts with the value of `settings.environment_id`. He lists environments from the second client's organization:

```
GET /v1/environments
```

He then picks a suitable ID from those results and puts it in `settings.environment_id` in place of the copied one.